**Reading a mod's text field line back to its props**

In the terminal, a Claude Code mod's pane can show this line:

```text
Note: Type a note and press Enter ⏎ add
```

Each part comes from a prop of the mod's `Input` element. The leading word is `label: 'Note'`, and the terminal itself adds the `: ` after it. The dim hint is `placeholder: 'Type a note and press Enter'`, visible only while the field is empty. It shows here because the starting text is `value: ''`. The final word, which tells the user what Enter does, is `submitLabel: 'add'`.